**Incident review (illustrative): one customer, three user profiles**

**Background.** A Python service uses Linked billing, part of the Claude Platform OAuth beta, to bill Claude API requests to its customers' Claude organizations. A user profile is a record in the service's own organization that stands for a customer. Creating it is the first step of linking: one profile for each Claude organization that will link, and none for a customer who already has a profile.

**What happened.** An onboarding job ran three times for the same customer and made this Anthropic Python SDK call on each run:

```python
client = anthropic.Anthropic()

profile = client.user_profiles.create(
    name="Example Customer Inc.",
    external_user_details={"reference_id": "cust_2abc3def"},
)

print(profile.id)
```

The team ended up with three profiles and had saved none of the IDs.

**Cause.** The author assumed that `reference_id`, the service's own ID for the customer, would make a repeated call return the first profile. It doesn't. Each create request makes a new profile, even when the `reference_id` is the same.

**Fix.** The job now looks at the customer's record before calling `create`. When the record has no profile ID, the job creates the profile and writes the returned `id`, a value such as `uprof_01HV9Z`, to the record. When an ID is there, the job skips the call.

**Second finding.** Anthropic had limited this team's organization to billing customers. Under that limit a profile needs `"access_type": "passthrough"`, and a profile without it can't be billed. The call above leaves the field out. The team added it to the create request for new customers, and for the profile it kept, it updated `access_type` instead of creating a fourth one.